**Claude Managed Agents: security through architecture**

Claude Managed Agents, Anthropic's suite of APIs for building and deploying autonomous agents, was designed on the view that agent security starts with architecture. Anthropic's argument, made in its November 12, 2026 announcement of self-hosting, is that when an agent runs unattended inside a company's code and systems, a person can't be relied on to check every step. The limits therefore have to be built into the system itself.